**Can I update project tasks in Notion without leaving a Claude chat?**

According to its Claude marketplace listing, the Notion connector lets you do that. The feature is called "Keep projects moving," and it names three actions on your Notion databases: creating tasks, updating statuses, and adding notes. All three are described as happening directly from chat. If your team tracks work in a Notion database, for instance, you could ask for a new task to be created or for an existing task's status to be changed during the conversation.